**Q: A colleague told me the Radix Underwriting plugin for Claude comes with four skills. Is that the right count, and what are they called?**

A: Four is right. The Claude marketplace listing for Radix Underwriting names these skills:

- `create-deal-from-docs` creates and fills in a Radix deal from whatever the user provides about a property.
- `expense-benchmark` measures a deal's operating expenses against its 10 closest comparable deals in the same account.
- `occupancy-forecast` builds a forward 30/60/90-day occupancy view from the deal's latest rent roll.
- `rent-roll-compare` compares two rent rolls for the same deal and reports what changed.

The plugin also bundles a connector, itself named Radix Underwriting, that connects to `underwriting-mcp.radix.com`.